**`include_inherited` on Claude Tag's List Slack Workspaces**

`include_inherited` is an optional boolean query parameter of the beta Claude API endpoint `GET /v1/organizations/claude_tag/slack_workspaces`. Set to `true`, it makes each workspace's `settings` show what applies in that workspace after the organization's Slack defaults are taken into account, and every member of `sources` names the level its value comes from. In that mode the request fails with 503 rather than resolve against a settings level that could not be read. Set to `false` or omitted, `settings` holds what each workspace itself stores.

```
GET /v1/organizations/claude_tag/slack_workspaces?include_inherited=true
```